Andy Fang, DoorDash's co-founder, observed on "Office Hours with Boris Cherny" that asking people to reimagine their work with AI did not go as well in the beginning when they stayed within the confines of their normal job. Faced with all the usual processes, he said, they give up pretty quickly. What worked really well was empowering them with a token budget and asking them to raise to the cross-functional leadership team whatever was hindering them outside of just generating code.